**Q: How do I get telemetry out of Code tab sessions in Claude Desktop?**

Configure it in your Claude Code managed settings, the organization-level settings that override project and user settings. In their `env` block, set `CLAUDE_CODE_ENABLE_TELEMETRY` along with the `OTEL_*` (OpenTelemetry) variables. The OpenTelemetry form under **Monitoring** in the admin console won't do this job, since it applies only to Cowork sessions.

Pay attention to where your users' sessions run, because local, cloud, and SSH sessions each read managed settings from different sources. Cloud sessions receive server-managed settings, and files deployed to a device don't reach them. An SSH session reads the managed settings file from the remote host unless a higher-ranked source takes priority.